Serving customers with this beta takes Anthropic's approval of your company, and without that approval use stays internal to your organization. A company that does offer it meets a separate set of rules for Access Transparency, which records Anthropic personnel access to covered data. Those rules are confined to one place, the organization through which customers' traffic runs. Both conditions belong to Enterprise Frontier Safeguards (EFS) on Claude Platform on AWS.